# Product spec: a progress panel for Claude Managed Agents workflow runs

**Background.** In Claude Managed Agents (beta, header `managed-agents-2026-04-01`), the session's agent can write a workflow, a program that runs many agents, and start a run of it. The server executes the run in the background, and the program passes results between agents and phases. This panel shows those runs to the user.

**Requirement 1: build each card from the event stream.** Runs are followed on the session's event stream. When `workflow_run.created` arrives, add a card with the name, description, and phases that the event shows. A phase is a named stage, such as "Read the contracts." Update the card from the phase events.

**Requirement 2: show a list of runs.** A session can have several runs open at the same time, so a single progress bar is not enough.

**Requirement 3: keep the agent's activity separate from a run's activity.** A run does not block the session's agent. The agent may keep working, check on the run, or end its turn while the run continues, so the end of a turn must not mark a card as finished.

**Requirement 4: treat the closing message as optional.** After a run ends, the agent gets a turn to read what the run did, then answers or starts another run. In some cases that turn comes later or never comes.

**Requirement 5: do not label `completed` as "no failures."** The server usually reruns a failed agent once on a new thread while the others continue. After a second failure, the program handles it or lets it end the run. A handled failure can still end `completed`, so instruct the session's agent to report what failed.